**Shortening the retention window in Claude Enterprise**

The retention window in Claude Enterprise sets how long conversation content is kept before automatic deletion. Shortening it later erases history that members had built up under the old window, and that content doesn't come back. For this reason the window should be agreed once, before members accumulate work under a number the organization will want to change.